Lena, a support team lead, added a secret for her channel's Claude Code sessions although she holds no special role. A developer parsing the audit history finds every permission flag false on her event and a field missing entirely on older events.

The field is `via_account_assignment`, inside `authorization_basis` on the `ccr_agent_proxy_credential_created` activity in the Compliance API feed (`GET /v1/compliance/activities`). It is true when an owner or admin assigned the actor directly as manager of the Slack channel, an assignment described by the `ccr_channel_manager_added` activity. In that case `via_full_manage` and `via_entitlement_leg` are false and `granting_role_ids` is empty. An excerpt of Lena's event:

```json
{
  "via_account_assignment": true,
  "via_full_manage": false,
  "via_entitlement_leg": false,
  "granting_role_ids": []
}
```

Events recorded before direct channel-manager assignments existed lack the field, and the parser should treat absence as false.